To learn what works in posts that have already been published, TechWolf's Content Studio plugin offers a skill that examines engagement patterns across those posts. Requests to review performance, find successful patterns or optimize future content are the cases that its Claude plugin marketplace description names. The skill for these requests is `analyze-performance`.